**Adapting a generic tlog-tiles client to the Access Transparency transparency log**

A developer who already has a client for tile-based logs can point it at the transparency log that Anthropic maintains for organizations with Access Transparency. The log is in beta, so endpoints and response shapes can change, and Access Transparency is available to eligible customers.

*What carries over.* The log serves its tiles, entry bundles and checkpoints (signed statements that commit to every entry so far) in the wire formats of C2SP tlog-tiles and C2SP signed note. Its Merkle tree, inclusion proofs and consistency proofs follow the algorithms in RFC 9162 (https://www.rfc-editor.org/rfc/rfc9162). Hash tiles are the primary interface, so a tlog-tiles client that supports ECDSA note keys can compute both kinds of proof itself. The proof endpoints are a convenience.

*What needs a wrapper.* The log is read through the Compliance API, so a thin layer around the client has to add:

- the `x-api-key` header;
- the `anthropic-version` header;
- the `organization_id` parameter, when the key belongs to a parent organization. This parameter names the enrolled child organization whose log the request reads.

*What to read.* Four public specifications underlie the log:

| Concern | Specification |
|---|---|
| Wire formats | C2SP tlog-tiles and C2SP signed note |
| Tree and proof algorithms | RFC 9162 |
| Canonical JSON for leaves | RFC 8785 |

The last row matters when the goal is to check specific events from the Activity Feed, because the verifier rebuilds each event's leaf entry and accepts the event if its inclusion proof matches.